`trade-study-report` is the skill in Anthropic's Claude for Manufacturing plugin that scores design options against weighted criteria. It has a specific rule for partial evidence, meaning analysis results that exist for only some of the options. The skill tells Claude to score what is analyzed, to report the gap for each unanalyzed option, and to "never impute a score" to fill it in. Imputing here means supplying an assumed value where no result exists.